Who runs the function when Claude needs, say, a calendar lookup that you wrote? Your code does. Claude only requests the call, and your application executes it and sends the result back. For Claude to make that request, you first define the tool with a name, a description and an input schema. On Claude Platform, tools defined this way are custom tools.